Ridership modeling at a city bus authority stalls partway, and the developer has been rerunning a notebook cell by hand until it finishes. She wants that automated without looping forever.

Her custom Agent Skill is returning `pause_turn`, the Claude Messages API stop reason for a paused long-running operation. A bounded loop in the Python SDK handles it:

```python
client = anthropic.Anthropic()
skills = [
    {
        "type": "custom",
        "skill_id": "skill_01AbCdEfGhIjKlMnOpQrStUv",
        "version": "latest",
    }
]
tools = [{"type": "code_execution_20250825", "name": "code_execution"}]
messages = [{"role": "user", "content": "Generate and process sample ridership data"}]
max_retries = 10

response = client.messages.create(
    model="claude-opus-5-6",
    max_tokens=4096,
    container={"skills": skills},
    messages=messages,
    tools=tools,
)

for _ in range(max_retries):
    if response.stop_reason != "pause_turn":
        break
    messages.append({"role": "assistant", "content": response.content})
    response = client.messages.create(
        model="claude-opus-5-6",
        max_tokens=4096,
        container={"id": response.container.id, "skills": skills},
        messages=messages,
        tools=tools,
    )
```

Any other stop reason ends the loop, and ten passes is the ceiling. Each pass appends the response content untouched and repeats the Skills and the code execution tool. The container ID prevents a fresh container and lost files.